Ten weeks from first line of code to company-wide production, and ten releases in nineteen days at the busiest point, were achieved by a single engineer working with Claude as a pair programmer. Anthropic's case study holds that a build like this would have needed years before Claude. What the engineer built was the platform that runs etoro's internal agents at the trading and investing company.